Tomasz is designing how his logistics company's software will reach a Model Context Protocol (MCP) server. He has read about the OAuth 2.0 authorization code flow, the standard pattern in which a person interactively approves access, and he keeps trying to bend it around a setup it does not match. He is close to inventing his own token scheme.

MCP has official authorization extensions for this problem. They supplement the core MCP specification with additional authorization capabilities, aimed at specific real-world cases in which the authorization code flow is the wrong fit. Two examples are software running with no human present and companies whose central identity provider enforces access policy. Tomasz should check the extensions in the modelcontextprotocol/ext-auth repository on GitHub, and confirm that his MCP client supports the one he picks, since none is on by default.